Stale items and gaps in what Claude remembers about a user's work can both be reviewed quickly in the Productivity plugin, a Claude marketplace plugin for task management and workplace memory. One command handles the quick triage of those stale items along with the memory gap checks. A user types it as follows, with no flag attached:

```
/update
```